**Which Admin API endpoint mints a new Claude API key? "Manages API keys" is in its feature list, but I can't find a create call.**

There is no such endpoint. The Claude Admin API cannot create API keys, and new keys are made in the Claude Console at platform.claude.com.

"Managing" here covers only keys that already exist: the Admin API can read them, rename them, and change their status. If you're designing a provisioning flow for a Claude Console organization, plan for key creation as a step done in the Console, then let your Admin API code handle auditing and upkeep afterward, such as checking each key's `expires_at` value.